### Will overriding the model on one session affect everyone else?

*Our team shares a single Claude Managed Agents agent from a Go service. I want to test another model in one session, but I'm nervous that my colleagues' sessions will pick up the change. Do I have to clone the agent first?*

You don't need a clone. The session's `agent` parameter has a form called `agent_with_overrides`, which lets a session run with a model, system prompt or tools that differ from the `Model`, `System` and `Tools` values set on the agent object. The override applies to that session only, so your colleagues' sessions are unaffected. An override does not replace the agent, though: the session still needs one that was already created with `client.Beta.Agents.New()`. Look up the exact Go field for this form in the Go SDK repository instead of guessing it from the name.